**Why a bundled Claude Code skill may be unavailable**

You can expect most of the skills that come included with Claude Code, known as bundled skills, to be there in each session. A small number are tied to a particular feature, so their availability depends on it. Dynamic workflows are one such feature: unless they are enabled, the bundled skill `/workflow-authoring` is not available to use.